Which image does a click position refer to during computer use on the Claude API? It refers to the full screenshot that your application returned, measured in that screenshot's pixels. Send screenshots that are already within the model's image limits. The reference frame is the same before and after a zoomed view, so a `left_click` is never interpreted against the zoomed image produced by the `zoom` member of the computer toolset, `computer_toolset_20260801`.